**Three Uses of ClickHouse Cloud Compared**

The Claude Marketplace lists ClickHouse Cloud as an "Analytical Database" that is "Powered by Claude". The listing describes a fully managed service for AI applications and real-time analytics that delivers sub-second query performance at any scale. Among the uses it names are real-time analytics, agentic analytics and observability. The claims below are the listing's own.

| Use | Main concern | What the listing claims |
|---|---|---|
| Real-time analytics | Volume and concurrency | The service ingests millions of rows per second and handles the most heavily concurrent workloads, without compromising query speed. |
| Agentic analytics | Questions in natural language | Users get answers, charts and artifacts from live data, and can ship agents for the whole team with ClickHouse Agents. |
| Observability | Diagnosing problems | The service helps find the cause of slow requests, failed workflows and poor AI responses. |

Real-time analytics concerns the database itself: how quickly data comes in and how much simultaneous work the service can take on while queries stay fast. Agentic analytics concerns how people reach the data, which is by asking ClickHouse Agents, the Claude-powered feature inside ClickHouse Cloud, in natural language.

Observability has a named audience. The listing says ClickHouse Cloud gives developers, SREs (site reliability engineers) and their agents the evidence to resolve incidents and improve application behavior. It adds a claim about cost and speed, namely that full-fidelity telemetry stays affordable to retain and fast to query.